**Receiving MCP events without an open connection or constant polling**

Some remote MCP servers sit in environments where a client cannot practically keep a long-running stream open or send poll requests often. For that case, the Model Context Protocol Events extension (SEP-3415, Final, created 2026-10-05) has the server initiate delivery: the client hands over a URL, and the server sends an HTTP POST to that address when events occur. This mode is called webhook delivery.